**Claude Agent SDK: third-party provider variables**

The Claude Agent SDK supports authentication through third-party API providers. Each provider pairs an environment variable with that cloud's credentials:

| Variable | Provider | Credentials to configure |
|---|---|---|
| `CLAUDE_CODE_USE_BEDROCK=1` | Amazon Bedrock | AWS |
| `CLAUDE_CODE_USE_VERTEX=1` | Google Cloud's Agent Platform | Google Cloud |
| `CLAUDE_CODE_USE_FOUNDRY=1` | Microsoft Foundry | Azure |

Setting the variable is one half of the setup, and configuring the credentials is the other.